Token counts and spending figures can be pulled into a program, for example one that produces a monthly cost summary. In a Claude Console organization, people can view what the organization uses and spends on the Usage page and the Cost page, but code takes a different route. Whether the organization is Claude Console or Claude Enterprise, the program calls the Usage and Cost Analytics API for token usage and cost.